**A BAA-eligible route to Claude's API outside the first-party platform**

Anthropic's Business Associate Agreement (BAA) is not limited to the first-party Claude Platform API and Claude Enterprise plans. A third HIPAA-ready service offers Claude's API, and its eligibility does not depend on whether Anthropic or Microsoft does the hosting, provided the HIPAA configuration is enabled. The trade-off is a smaller feature set, since certain features, the Compliance API among them, are missing there. This service is Claude in Microsoft Foundry.